Some vendors give each customer a different server address. An agent that handles on-call handovers for many client companies runs into this: its developer learns the address only once a job starts and cannot write the list ahead of time. A second key, for a paging service, always goes to one known host.

On Claude Managed Agents, both keys can be `environment_variable` vault credentials, whose real value is substituted into outbound requests. The `networking` field inside `auth` should differ. When domains can't be enumerated in advance, use:

```json
{ "type": "unrestricted" }
```

For the paging key, use the strongly recommended form:

```json
{ "type": "limited", "allowed_hosts": ["api.paging.example"] }
```

The limited form prevents the key from ever being sent to unauthorized hosts. In either case, the environment's own networking must let the agent reach the domain.